A security researcher downloads an unfamiliar repository from a stranger and plans to have Claude Code explore it. She has shell command sandboxing switched on and assumes that makes the experiment safe.

That assumption goes too far. Claude Code's sandboxed Bash tool, the built-in per-command sandbox, can be bypassed by anyone who is able to choose the commands Claude runs, and a malicious repository is one way to gain that control.

Stronger isolation, such as a container, a virtual machine, or the sandbox runtime (a beta research preview), encloses more of the session, yet two risks hold under every approach. If the session can reach the network, it can leak data that Claude can read. If it can write to the project directory, it can change the code there. She should weigh network access, readable data, and write access before starting.